**One session, two repositories, one set of project settings**

A mobile developer, Jonas, starts a session that includes both the app repository and the backend repository. The backend's formatting hook never fires, and an environment variable that its settings define is unset.

Jonas is working in a Claude Code self-hosted environment (public beta on Team and Enterprise plans), where a runner executes cloud sessions on company infrastructure. Outside a project thread, a session with several repositories reads project settings from the directory it starts in, so at most one repository's `.claude/settings.json` takes effect. For any other repository's file, hooks don't run, deny rules don't apply, and `env` isn't set. In a project thread, no repository's file takes effect as project settings.

For a hook or permission rule that must hold wherever a session starts, the runner's operator puts it in `~/.claude/settings.json` on the runner host.